**Checking that a notification really came from Zoom**

Ingrid is reviewing a pull request for a music school's lesson app. The new endpoint accepts meeting notifications from anyone who posts to it, and she asks how it can tell genuine ones from fakes.

The Zoom plugin for Claude answers with `verifyZoomSignature`, in its guide "Meeting + Webhooks + OAuth Refresh Orchestration":

```ts
const ts = String(req.headers['x-zm-request-timestamp'] || '');
const sig = String(req.headers['x-zm-signature'] || '');
const rawBody = (req as any).rawBody || JSON.stringify(req.body);
const msg = `v0:${ts}:${rawBody}`;
const expected = `v0=${crypto.createHmac('sha256', secret).update(msg).digest('hex')}`;
return sig === expected;
```

It reads the timestamp and signature headers and builds the message `v0:{timestamp}:{rawBody}`. It then computes an HMAC-SHA256 hex digest with the webhook secret, adds the prefix `v0=`, and compares the result with the signature header. The body comes from `req.rawBody`, falling back to `JSON.stringify(req.body)`. For Express, the guide says to capture the raw request body in `express.json({ verify })` and use it for verification.